Fallback alerting, in the fictional example ONCALL.md of Anthropic's oncall-kit, applies when no pager is reachable: @eng-escalation is @-mentioned in `#checkout-oncall`. The policy records an accepted limitation, that @-mentions don't penetrate Do Not Disturb (DND), so this is "business-hours-grade coverage, chosen knowingly." A separate out-of-band path covers Slack being down: the pager's own incident notes plus the bridge line in the incident-response handbook.